Why escalate to a demand letter now, and was the issue raised informally and answered? Is a statute of limitations, ongoing harm window or business event forcing the timing? How is the letter delivered, who signs, and who gets copies among internal stakeholders, counsel and, if tendering pre-demand, the insurance carrier? Delivery is asked rather than defaulted, and the recipient's compliance deadline reuses the response window captured in the opening posture step. These close the core of the demand-intake skill in Anthropic's claude-for-legal litigation-legal plugin.